Fatima, a security engineer at a design software company, tests the filters newly attached to the team's Claude apps gateway. She types a blatant "ignore your instructions" prompt in Claude Code, expecting a block, and the prompt goes through.

The likely reason is missing input tags, the markers around prompt text that some Amazon Bedrock guardrail filters depend on. By default the gateway adds none, so a filter that Bedrock applies only to tagged input doesn't run on gateway traffic. The prompt attacks filter needs them. Setting `input_tagging` in the upstream's `guardrail` block makes the gateway add the tags:

```yaml
    guardrail:
      id: gr-abc123
      version: "1"
      input_tagging: user_messages
```

This key requires Claude Code v2.1.316 or later on the gateway server. Fatima should try it on a test gateway first, because Amazon Bedrock's documentation says every filter stops evaluating untagged content once a request carries tags.